A support engineer often copies long customer error reports into the Claude Code chat box in VS Code and types a short question underneath. He wanted Claude to be able to tell the copied material from his own words, and once he saw a notice that characters had been stripped from a paste.

Claude Code 2.1.280 made two improvements to that chat box. A paste over 800 characters, or over 2 line breaks, is marked so that Claude can tell it from what the user typed; crossing either threshold is enough. Separately, invisible Unicode formatting and tag characters are removed. For pasted text, the removal comes with a notice, which is what the engineer saw. For anything else in the prompt, those characters are removed before it is sent.